**Can I give a Managed Agents session extra system instructions after it has started?**

*I assumed system-level context was frozen once a session began, so I've been starting new sessions to add any. Is that necessary?*

No. Claude Managed Agents (beta) has a `system.message` event that appends system-level context to an existing session. The added context applies to the current turn and carries into later turns as well.

You send it through the SendEvents request in the same envelope as a `user.message`: an object with an `events` array. The event's type is set as `type: "system.message"`.

Support depends on the agent's primary model. Claude Sonnet 5.5 and later accept these events, for instance, while Claude Sonnet 5 does not.